**My understanding is that Lusha's lookalike feature in Claude only matches companies, not people. Correct?**

Not quite, since it handles both. The `lookalike-prospect` component of the Lusha plugin, listed in the Claude marketplace, finds either companies or contacts that are similar to a set of references. After finding the matches, it enriches the results with verified phone numbers. Lusha's listing says to use it when a user asks for something like "find companies like my best customers", where the best customers serve as the reference set, and it also covers requests for more contacts like ones the user points to.